An engineering finance analyst is reviewing her company's spending commitment with Anthropic. Her director wants a real example of a company that applied some of such a commitment to the platform where its AI agents run.

CodeRabbit is that example. In a customer spotlight published with the Claude Marketplace announcement on September 23, 2026, Anthropic reported that CodeRabbit used the marketplace to put part of its Anthropic commitment toward Vercel. Vercel is where CodeRabbit's coding agents run.

The Claude Marketplace brings plugins and connectors, agents and products, and service partners into one place, and it lets customers use a portion of their committed Anthropic spend on Claude-powered software from other companies. In her note she should keep the word "part": by Anthropic's account, CodeRabbit directed part of its commitment to Vercel.